The list-threads endpoint, `GET /v1/sessions/{session_id}/threads`, lets a developer find which thread of a Claude Managed Agents (beta) session ran a turn. It is useful when a stream delivers buffered events without the preview events `event_start` and `event_delta`, since one possible cause is that the turn never touched the thread being streamed. The Python SDK lists threads like this:

```python
for thread in client.beta.sessions.threads.list(session.id):
    print(thread.id, thread.parent_thread_id)
```

The other possible cause is a connection that didn't opt in with `event_deltas[]`.